Andre manages a software team at a government agency. His developers say they do all their coding inside Claude Desktop and never touch a terminal, yet the organization owner reports plenty of Claude Code usage. Andre wants to know where it came from.

The **By product** table on the Claude for Government Analytics page breaks usage down by the Claude product it came from. Code sessions in Claude Desktop run on Claude Code, so they are counted in the Claude Code row, along with any use of the standalone Claude Code command-line tool. Chat and Cowork activity in Claude Desktop is counted together in a single Claude Desktop row. His team's desktop coding sessions therefore show up under Claude Code. To see which models were involved, the owner can check the **By model** table, which lists each model used in the selected time window.